Nearly every case in a payments team's agent test suite now passes, and the engineer who maintains it suspects the results no longer tell him much. Last week his team also handled a production outage that none of the cases anticipated. Anthropic's AI-native SDLC playbook says an eval suite, the set of tasks and checks that shows whether an agent still works to standard, should be treated as a live suite. Its reasoning is that as models improve, cases that once discriminated stop doing so, and new cases arising from ongoing monitoring must be added. The playbook also says each production incident gets an eval, written by the team that owned the incident. Since his team owned the outage, it writes that eval, which then stays in the suite as a regression test.